During software training sessions, an instructor often wants a short break in what the trainees are shown, then wants to pick up again, and at the end wants to finish for good. The developer who maintains the training portal needs three buttons.

The Zoom Video SDK for Web has one method on the media stream for each. As listed in the screen-share guide of the partner-built Zoom plugin in Anthropic's knowledge-work-plugins repository, `pauseShareScreen` pauses an outgoing screen share, `resumeShareScreen` resumes it, and `stopShareScreen` stops it. All three are awaited and called without arguments.

```javascript
// Pause
await stream.pauseShareScreen();

// Resume
await stream.resumeShareScreen();

// Stop
await stream.stopShareScreen();
```

These calls control the instructor's own outgoing share, the one begun with `stream.startShareScreen`. The `stream` object is what `client.getMediaStream()` returns.